Two arguments in and two values out describes how Go code gets a client for the Anthropic-operated Claude API on Google Cloud. The inputs are `ctx` and `googlecloud.ClientConfig{}`, and the outputs are a `*googlecloud.Client` and an error.

```bash
go get github.com/anthropics/anthropic-sdk-go/v2
```

```go
import "github.com/anthropics/anthropic-sdk-go/v2/googlecloud"

c, err := googlecloud.NewClient(ctx, googlecloud.ClientConfig{})
```

Mixing `/v2` imports with the bare module path breaks compilation. The function shown, `googlecloud.NewClient`, builds the beta client for Claude Models on Google Cloud (Anthropic managed).